**Organization controls in the Anthropic Python SDK: how each one is read and written**

The Anthropic Python SDK places organization-wide administration under the beta namespace `client.beta.organization`. Four resources there govern limits and settings, and each has its own pattern of reads and writes. Below, `client` is an SDK client and `**params` stands for a call's keyword arguments.

Rate limits are read-only at the organization level. The resource has exactly one method, `client.beta.organization.rate_limits.list(**params)`, which sends GET /v1/organizations/rate_limits and returns `SyncPageCursor[BetaOrganizationRateLimit]`.

Compliance settings and the IP allowlist share a two-method pattern with no identifier in the path. `client.beta.organization.compliance_settings.retrieve()` takes no arguments and sends GET /v1/organizations/compliance_settings, while `client.beta.organization.compliance_settings.update(**params)` sends a POST to that same path. Either call yields a `BetaComplianceSettings`. For the allowlist, `client.beta.organization.ip_allowlist.retrieve()` and `client.beta.organization.ip_allowlist.update(**params)` use GET and POST on /v1/organizations/ip_allowlist, the read again takes no arguments, and both return `BetaIPAllowlist`.

Spend limits form a collection whose members are addressed by `spend_limit_id`. The resource `client.beta.organization.spend_limits` has four methods:

| Method | Request | Returns |
|---|---|---|
| `set(**params)` | POST /v1/organizations/spend_limits | `BetaSpendLimit` |
| `retrieve(spend_limit_id)` | GET /v1/organizations/spend_limits/{spend_limit_id} | `BetaSpendLimit` |
| `list(**params)` | GET /v1/organizations/spend_limits | `SyncPageCursor[BetaSpendLimit]` |
| `delete(spend_limit_id)` | DELETE /v1/organizations/spend_limits/{spend_limit_id} | `SpendLimitDeleteResponse` |

The verb for writing differs between these resources. Compliance settings and the IP allowlist are changed with `update`, but a spend limit is written with `set`, and `spend_limits` has neither a `create` nor an `update` method.